**Q: As I understand it, Claude for Financial Advisors only sees what I could already see in the tools I link. Is that accurate? And does our data get used for training?**

That's accurate. With Anthropic's Claude for Financial Advisors plugin, Claude reaches only the systems you connect, and it uses the access you already have in each of them. Every connected platform remains the system of record for its own data. On training, the commitment is tied to plan type: on Team and Enterprise plans, Anthropic does not train its models on your data by default.